**Naming rules for matter folders in `litigation-legal`?**

Each folder takes the matter's slug as its name, matched exactly. A slug in the `litigation-legal` plugin (anthropics/claude-for-legal) is a short identifier written in lowercase, with hyphens between words and the year at the end. The plugin's `matters/_README.md` offers these samples:

```
acme-v-us-2026
ftc-inquiry-2026
employment-smith-2026
```

The trailing year is there so that a slug stays stable even if a similar matter arises later. A matter with the slug `ftc-inquiry-2026` therefore lives in `matters/ftc-inquiry-2026/`, with no variation in spelling or case.